Traffic through a ski resort's connection between Claude and its lift-pass tools tripled overnight, and the team found out two days later by chance. Digging in, the developer also could not say which build of the containers was running, since the deployment pulled them by a loose tag.

Both problems have a recommended practice under MCP tunnels, the Claude Platform research preview feature that connects Claude to MCP (Model Context Protocol) servers. First, monitor the logs of the tunnel stack, the components the resort runs itself, and alert on warnings, errors and unusual traffic patterns. An alert of that last kind fits the overnight spike. Second, keep images updated: track new releases of the tunnel's proxy, and pin images by SHA-256 digest so that the deployment names the exact image it runs.